**Code review: a Python size check for images sent to Claude on Amazon Bedrock (bedrock-runtime)**

The change adds a guard that runs before an image goes to Claude through the Messages API on Amazon Bedrock (bedrock-runtime). It uses only the Python standard library.

```python
import os

def fits(path, limit_bytes):
    return os.path.getsize(path) <= limit_bytes
```

**Comment 1: the wrong thing is measured.** This platform supports vision for all Claude models through the Messages API, accepts only base64 image sources, and limits each image to 5 MB in base64-encoded form. The function looks at the raw file, which is smaller than its encoding, so an oversized image can slip past. Suggested version:

```python
import base64

def encode_checked(path, limit_bytes):
    with open(path, "rb") as f:
        encoded = base64.b64encode(f.read())
    if len(encoded) > limit_bytes:
        raise ValueError("encoded image too large")
    return encoded.decode("ascii")
```

**Comment 2: one image is not the whole request.** The total request size on bedrock-runtime is lower too, so the caller should watch the combined payload when it sends several images.

**Comment 3: reuse across AWS.** The Messages API on Amazon Bedrock has the same base64-only rule and the same 5 MB cap, so the helper serves both Bedrock offerings. Claude Managed Agents on Amazon Bedrock supports images for all models and likewise needs base64 sources, which makes the encoding step useful there. Claude Platform on AWS is different: it isn't confined to base64, so code targeting it shouldn't be forced down this path.